A technical writer reviews a teammate's interactive command and finds seven choices on one question, the first explained at length and the others left as bare words. She wants a standard to point to.

The command-development skill in Anthropic's plugin-dev plugin offers one for options in AskUserQuestion, the multiple-choice tool used by Claude Code slash commands. It advises 2-4 options, specific and clear labels, descriptions that explain what each option does, visible trade-offs so that the user understands the implications, and equal detail across all options. Two options from the skill's authentication example show the shape:

```typescript
{
  label: "OAuth 2.0",
  description: "Industry standard, supports multiple providers"
},
{
  label: "JWT",
  description: "Stateless, good for APIs"
}
```

Her review can ask for the list to be cut to four or fewer and for each remaining option to be explained equally. Users can always choose "Other" for custom input.